A warehouse-software engineer is setting up an assistant that refactors inventory code and has no use for the internet. Her draft workaround is a system prompt line saying "do not browse". Claude Managed Agents has a setting for this: the two web tools, `web_fetch` and `web_search`, each have an `enabled` flag in the agent toolset. In the Java SDK (beta namespace, `client.beta()`), add one config per tool on the `BetaManagedAgentsAgentToolset20260401Params` builder:

```java
.addTool(BetaManagedAgentsAgentToolset20260401Params.builder()
    .addConfig(BetaManagedAgentsWebFetchToolConfigParams.builder().enabled(false).build())
    .addConfig(BetaManagedAgentsWebSearchToolConfigParams.builder().enabled(false).build())
    .build())
```

This goes on the `AgentCreateParams` builder passed to `client.beta().agents().create`. Each tool has its own config class, so turning both off takes both calls. The two classes are imported from `com.anthropic.models.beta.agents`, the same package as the toolset class.